**How many cases to start with when evaluating a Claude application**

A developer building the first eval for an app that runs on Claude has to balance a stable score against a set that someone will really review. Roughly fifteen to a hundred examples meets both needs. Growing the collection afterwards is always possible, so the first version does not have to cover everything. These examples make up the eval's input set, one of its three parts alongside a runner and a grading method.